**Why do `connectors_used_count` and the artifact count appear both in `chat_metrics` and under `chat_cowork_unified_metrics.chat`? Are they defined differently?**

The definitions match. In the List User Activity response (`GET /v1/organizations/analytics/users`, Claude Enterprise plan, `read:analytics` scope), `connectors_used_count`, `distinct_artifacts_created_count` and `distinct_connectors_used_count` under `chat_cowork_unified_metrics.chat` are the same measures as their namesakes in `chat_metrics`. What differs is the activity covered: the unified versions apply to activity recorded while members had Chat and Cowork unified (Cowork's features inside claude.ai chat) turned on. Note that `distinct_connectors_used_count` is approximate in date-range mode, typically within 2%, and null on aggregated rows where it cannot be computed.